**Which add-ons Claude can read, locally and remotely**

A support engineer at a game studio is asked whether installed plugins will keep working once Claude Desktop Code sessions are restricted to project folders. Some staff work on laptops, and others connect to build servers over SSH.

The restriction is `allowedWorkspaceFolders`, the list of folders that Claude works in. Claude's Read, Grep, and Glob tools can still read some plugin install folders outside it. In a local session with `disableSideloadFlags` unset or `false`, this covers:

* Plugins and skills that Claude Desktop delivers
* Plugins that users install from marketplaces
* Plugins that the device's Claude Code managed settings turn on

In a session over SSH, it covers plugins that Claude Desktop copies to the host. Plugins turned on by managed settings need Claude Desktop 4.23118.0 (managed-settings file) or 5.1231.0 (macOS configuration profile or `HKLM` policy). Write and Edit remain refused in these folders.